**Q: My Claude Code mod's backdrop `Svg` doesn't appear in the Desktop app, even though it's a pretty flat file. What could block it?**

In the Desktop app, a backdrop `Svg` isn't drawn when its `source` passes any of these limits:

- 128 levels of nested tags, counting the root `<svg>`
- 512 filter elements whose names start with `fe`, such as `<feOffset>` or `<feMergeNode>`
- 256 `<pattern>`, `<mask>`, `<clipPath>`, and `<marker>` elements combined

Since your file is flat, check the attributes first. Quote every attribute value, because otherwise tags that aren't nested can count as levels and push you past 128. A further limit of 4,096 applies to the deepest nesting level multiplied by a count of link elements such as `<use>`.